An apartment-maintenance triage bot on Claude Mythos 5.1 loses reasoning somewhere, and its developer has started writing a JSON comparer plus a replay loop by hand. The preserved-thinking migration workflow of the `claude-api` skill already ships a script for each job.

`prefix_diff.py` answers what changed. It diffs consecutive request bodies in the parts the preserved-thinking check compares (the system prompt, tools and messages before each `thinking` block) and names the difference in the API's own vocabulary. With `--scan` it greps a repository for the usual culprits.

`drop_block_probe.py` answers what the change cost. It replays a captured conversation with the controls turned on and records what the API dropped and why, per turn and per conversation.

Run both from the project directory, with the skill's base directory prefixed to the script path, so that relative capture paths resolve.